The effective limits endpoint, `GET /v1/organizations/spend_limits/effective`, lists one row per current Claude Enterprise member in `data`, with a top-level `next_page` cursor. It is part of the Spend Limits API and needs the `read:spend_limits` scope. A row looks like this:

```json
{
  "scope": { "type": "user", "user_id": "user_01AbCdEfGh" },
  "actor": {
    "type": "user_actor",
    "user_id": "user_01AbCdEfGh",
    "name": "Jane Smith",
    "email_address": "jane@example.com",
    "deleted": false
  },
  "amount": "50000",
  "currency": "USD",
  "period": "monthly",
  "source": { "type": "seat_tier", "seat_tier": "enterprise_standard" },
  "spend_limit_id": "spl_01XyZaBcDeFgHiJkLmNoPq",
  "period_to_date_spend": "31402.5"
}
```

Here `source` shows that the $500.00 limit comes from a seat tier.